**Timeline: a log-analysis session, turn by turn**

This trace follows a Claude Managed Agents multiagent session (beta). The coordinator must explain an outage from the logs of many services. Its roster, the list of agents it may delegate to, has one entry named "Log reader".

**Turn 1.** The coordinator lists the log directory itself. Delegating that step would cost a round-trip plus a briefing for a subagent that knows nothing of the conversation, which is too much overhead for one small action.

**Turn 2.** It spawns twelve Log readers, one per service. A single roster entry covers all twelve, because a rostered agent can be spawned many times. Each spawn returns immediately, and no findings are available yet. Child threads in the session: 12.

**Later turns.** Reports arrive after the spawning turn. Once they are in, the twelve threads sit idle, and the count remains 12, since idle threads are included in the session's limit.

**Second wave.** The findings point at ten more services, so ten more readers start. Child threads: 22.

**Third wave.** Six database logs remain. Six new threads would bring the total to 28, past the maximum of 25 child threads per session. Only three slots are open.

**Making room.** The twelve finished threads from the first wave are archived, which is how a long session gains space for more. The six database readers then fit.

One consideration applies before archiving. Threads are persistent, so a subagent called earlier can take a follow-up and still has its prior turns. Threads whose readers are likely to get another question are the ones worth keeping.